**Q: How many user profiles per customer for EFS? One of ours builds an app that serves Claude to its own customers, if that changes anything.**

It does change the count. The default for Enterprise Frontier Safeguards (EFS) onboarding is a single user profile for each customer. A customer who serves Claude to customers of their own is the exception and needs two user profiles.

Creating the profile isn't enough, even for a customer found on Anthropic's eligibility list. A place on the list doesn't grant EFS approval, so you also mark the user profile as eligible, which puts the customer forward for Anthropic's decision. Then save the user profile ID alongside your own record for that customer.